A router-hardening chatbot built on Claude Mythos 5.2 gives vague answers about an advisory published in August 2026. The developer, at a verified organization, is puzzled: the model was released on November 9, 2026, so August seems comfortably in the past.

Release date and knowledge date are separate things. The training data cutoff of Claude Mythos 5.2 is June 2026. Its reliable knowledge cutoff, meaning the date through which the model's knowledge is most extensive and reliable, is also June 2026. An August advisory falls after both dates, even though it predates the release.

The practical fix is to supply the advisory's text in the request, where the 1M-token context window leaves plenty of room. The bot's logic can treat June 2026 as the dividing line and attach reference material for anything newer.